Letting the SDK drive the back-and-forth between Claude and a browser takes two moves with the beta browser toolset: build a runner from `model`, `max_tokens`, `tools` and `messages`, then loop over it. In Anthropic's TypeScript SDK, with `browser` as the driver that operates the browser:

```typescript
const runner = client.beta.messages.toolRunner({
  model: "claude-opus-5-6",
  max_tokens: 1024,
  tools: [browser],
  messages: [{ role: "user", content: "Open example.com and tell me its heading." }]
});
for await (const message of runner) {
  console.log(message);
}
```

This object is the tool runner; Python iterates it with `for message in runner:`.